**Q: Surely the older Claude Fable 5 is cheaper than the newer ones? I'd like to save money on a cache-heavy workload.**

It's the opposite for cached prompts. Claude Fable 5 (`claude-fable-5`) and Claude Mythos 5 (`claude-mythos-5`) are earlier releases that the Claude API still serves by ID, with Claude Mythos 5 limited to verified organizations. They have the same tier, limits and per-token pricing as Claude Fable 5.1, which is $10 input and $50 output per million tokens (MTok).

The exception is cache reads: $1/MTok on these two models, against $0.25 on Claude Fable 5.1, or four times as much. For new work, prefer `claude-fable-5-2`, priced at $8 / $40 per MTok with $0.20 cache reads.